Setting `inference.thinking_binding` to `true` keeps a model's earlier thinking on a self-hosted Claude Managed Agents server whose model gateway uses the `anthropic-messages` format. It has a precondition. The gateway must forward the `anthropic-beta` header and the `thinking.block_binding` request field, and turns can fail if it doesn't. Confirm the forwarding first, then add the setting:

```yaml
inference:
  thinking_binding: true
```